**Which Terraform destroys archive Claude API keys permanently?**

Two kinds of keys get permanently archived as a side effect of tearing down infrastructure with the Anthropic Terraform provider. Developer API keys go when their workspace goes, which happens on destroying `anthropic_workspace`. Service account keys go when their account goes, which happens on destroying `anthropic_service_account`. In each case the parent object is archived permanently as well. If a resource has deletion protection switched on, `terraform destroy` stops with an error rather than carrying out the archive.